**Q: I'm new to the Zoom plugin for Claude. I assumed its Contact Center skill only helps with chat widgets on websites. Is that right?**

No, website embeds are one of three surfaces. The `build-zoom-contact-center-app` skill, part of the partner-built Zoom plugin in the anthropics/knowledge-work-plugins repository, gives implementation guidance for these kinds of Zoom Contact Center work:

- Contact Center apps that run inside the Zoom client, which follow the Zoom Apps SDK path.
- Web channel embeds, covering chat, video and campaign.
- Native mobile SDKs for Android and iOS.

A developer building an in-client app, a developer adding video to a web page and a developer working on an iOS app all fall within the skill's scope.